To tell the Claude API which Workspace you want back from Get Workspace, put the Workspace's ID into the request URL itself, as the last part of the path. That ID is passed as a string. In the route template `GET /v1/organizations/workspaces/{workspace_id}`, this slot is the path parameter called `workspace_id`, and the endpoint has no other path parameter.